Code that Claude produced was usually run through tests, a piece of research or analysis was cross-checked against sources and given a second opinion, and written work was judged with domain knowledge plus a peer's careful read for fit. Claude Academy participants described these differing methods in Anthropic's study of how people check Claude's work, which interviewed 129 of them. Each method is a version of what the study calls an external source of truth, and which one people chose depended on the kind of work.